**Error-string glossary for Claude API tool use**

These entries cover messages that the Claude API returns at request time. Each shows part of the message, and `...` marks text that varies.

`At least one tool must have defer_loading=false`
Every tool in the request carries `defer_loading: true`. Deferred tools are loaded inline by tool search, which lets a tool come into play mid-conversation without breaking the prompt cache, as long as it was declared that way from the first request. Remove the setting from at least one tool. The tool search tool itself must never be deferred.

`Invalid regex in pattern field: ...`
A tool with `strict: true` has a `pattern` that contains a lookahead, a lookbehind or a syntax error. Delete the lookarounds and correct the syntax.

`Unsupported regex feature in pattern field: ...`
The strict tool's `pattern` relies on something that strict mode can't compile. Backreferences, word boundaries and large `{n,m}` ranges are examples. Write a simpler pattern.

`The block is bound to a different conversation`
This one applies to models with preserved thinking. A thinking block was sent back after the system prompt, the tools, or a message earlier than the block had been changed. Dropping the invalid thinking blocks gets the conversation moving again. Appending updates, and leaving what was already sent unedited, keeps the error from recurring.

`tool_use ids were found without tool_result blocks immediately after`
Claude requests a tool with a `tool_use` block, and the application answers with a `tool_result` block. Either some `tool_use` IDs got no answer, or the user message opened with something other than a `tool_result`. Supply one result for each `tool_use` block in the assistant response, and place all of them ahead of any text.